Routing code for a multi-model Claude API conversation needs no branch that toggles the preserved-thinking beta settings at each change of model. One condition governs acceptance, and it is the request's `thinking` type, which on all models that run the check has to be `adaptive`. With a type that allows it, the beta header and the `block_binding` object stay in place from one model to the next.